**I keep seeing Qrp mentioned as a Claude plugin. What is it supposed to do?**

Qrp is a plugin in the Claude marketplace, listed at claude.com/marketplace/plugins/qrp. Its listing describes it as "A local cryptographic inventory for developers and AI agents that carries verifiable coverage and its own limits inside the CBOM." A cryptographic inventory is a record of the cryptography that software uses, and CBOM is the listing's name for the document that holds those findings. By that description, the CBOM from Qrp contains more than the findings: it also carries coverage that can be verified, along with a statement of the inventory's own limits. The listing names two audiences, developers and AI agents.